Priya maintains an internal tools catalog and has been handed the address of a Model Context Protocol (MCP) server written by a contractor she has never met. She wants to see what tools and resources it offers before anyone on her team relies on it, but she is wary of connecting her usual setup to software she has not reviewed.

The MCP Inspector (v2) is a developer tool built for connecting to servers you have not vetted. It treats whatever a server under test sends as hostile, untrusted input, so that content is escaped, sandboxed or bounded. The OAuth requests a server can steer are also kept away from cloud metadata services.

One limit matters for Priya. If the contractor's server is a stdio server, the Inspector starts it as a local process with her own user privileges, so she should wrap its command in a container if she does not trust it.